**Q: New to this provider. Once I've looked up an environment with the Anthropic Terraform data source, what can I actually read off it?**

The `anthropic_beta_environment` data source in the Anthropic Terraform provider exposes nine top-level read-only attributes: `archived_at`, `config`, `created_at`, `description`, `id`, `metadata`, `name`, `scope` and `updated_at`. Most are Strings. The exceptions are `metadata`, a Map of String, and `config`, a nested set of attributes that holds the environment configuration. You reference any of them the same way:

```hcl
data "anthropic_beta_environment" "example" {
  environment_id = var.environment_id
}

output "environment_scope" {
  value = data.anthropic_beta_environment.example.scope
}
```

The inputs, `environment_id` (required) and `betas` (optional), are separate from this read-only list.